"Every hour an advisor spends assembling information is an hour not spent with a client," said a partner quoted by Anthropic on its page for Claude for Financial Advisors. The partner claimed that an advisor can come to understand certain elements of a financial plan or a household in the time a question takes to ask. What makes this possible, in its account, is combining Claude with Tamarac and MoneyGuide.